If customers say "cancel my booking" and the relevant tool is described only as "terminates a reservation record," the two vocabularies do not overlap. The fix is to put user words such as "cancel" and "booking" into a clear description. Gaps like this come to light when a developer tracks the tools that Claude actually discovers and then revises the wording based on the results. Both habits are optimization tips for the tool search tool, the Claude API feature that loads tools from a catalog on demand.